**Default effort and no geo pin: tracing the cause**

A session in the Claude Managed Agents beta may run at its model's default effort level and without the agent's `inference_geo` pin, even though the agent defines both. That happens when the session replaced the model and left those keys out, since the agent's values are not carried over. The fix is to write `effort` and `inference_geo` into the model object, whose shape is `{id, speed?, effort?, inference_geo?}`. That object is the `model` override of `agent_with_overrides`.